**So I validated my Claude Code plugin, and it's grumbling about my remote MCP server's URL and one of its headers, even though the URL is perfectly well formed. What's it unhappy about?**

Those sound like the MCP warnings in `claude plugin validate`, which require Claude Code v2.1.281 or later. One fires for an `http://` or `ws://` URL pointing at a non-loopback host, meaning a host other than the local machine. Another fires when a header value looks like a literal credential written into the config.

Both are warnings, not errors; a remote `url` that isn't a valid absolute URL would be an error. Passing `--strict` turns warnings into failures in CI.